**Q: I opened the Claude in Chrome side panel and it looks nothing like I remember. Did my install break? I also thought those chats only lived in that one browser.**

The different look is expected. On Pro, Max, Ultra, and Team plans, the Claude in Chrome side panel now runs as a Claude Cowork session. The same is true on Enterprise plans where an admin has enabled it. Because it is a Cowork session, the panel uses the same interface as Cowork on the web and on desktop.

Those chats aren't confined to one browser either. Conversations from this side panel are saved to your history, and you can reopen them on your other devices.